**Sending a string back from a Go tool handler**

A tool handler has computed a sentence and needs to hand it back to Claude. Under the beta tool runner in the Anthropic Go SDK, the handler's return type is not a plain string, so the sentence gets wrapped twice. It goes first into the `Text` field of `anthropic.BetaTextBlockParam`, whose address is then assigned to `OfText` on `anthropic.BetaToolResultBlockParamContentUnion`. Here `input` is the handler's argument struct, which has a `City` field:

```go
return anthropic.BetaToolResultBlockParamContentUnion{
    OfText: &anthropic.BetaTextBlockParam{
        Text: fmt.Sprintf("The weather in %s is sunny, 72°F", input.City),
    },
}, nil
```